**Carrying on while a slow tool call finishes**

Nadia, a finance-systems developer, opens a second terminal whenever she asks Claude Code for a slow report from a connected tool, assuming the first session will stay blocked until the report is done.

Claude Code handles the wait through automatic backgrounding of long MCP tool calls. MCP, the Model Context Protocol, is how the reporting tool is connected. When an MCP tool call in the main conversation runs past two minutes, it moves to a background task. Claude keeps working and gets the result when the call ends.

The timing differs in Code Mode. There, a call made from code waits up to ten minutes before it becomes a background task, so that the code can get the result. Some calls never move, including calls to IDE servers.